**Runner egress rule: required coverage**

The runner egress rule, the outbound network rule for self-hosted Claude Code runners behind the self-hosted Agent Proxy (public beta), must cover IPv4, IPv6 and the runner itself. It allows loopback, with an exception: it must not allow a local DNS resolver or another local service that forwards traffic. Inbound connections to the runner have to be limited as well.